A founder building a contract-review tool wonders what a large legal company looked for when it picked a language model. Jeff Reihl, Executive Vice President & Chief Technology Officer at LexisNexis Legal & Professional, gave his company's reasons in Anthropic's August 23, 2023 announcement. He said it is important to understand AI's capabilities and limitations, and to work with partners that deliver data security and best-in-class training of large language models. He added: "Legal use cases also require high-quality technical analysis, long context windows for processing detailed documents, and fast outputs." Those needs, he said, were why LexisNexis chose Claude 2 on Amazon Bedrock as an important part of its AI strategy. These are Reihl's stated criteria for LexisNexis.